Maren has joined an open-source team and has been asked to add a new automated job to the anthropics/claude-code repository on GitHub. The job will call Claude, and she wants to know what safety rules the existing jobs follow before she writes her own.

The repository's CLAUDE.md file holds the answer. It gives guidance for Claude Code and other coding agents working in that repository, and its part on security hardening for GitHub Actions says that workflow jobs calling Claude run with three protections: an egress-firewall runner that filters outbound traffic, a network allow list of reachable hosts, and auto permission mode for steps that run the Claude Code action. The file says to keep these protections whenever a workflow is added or edited, so Maren's new job needs all three, and any later edit must leave them in place.